**Q: I deleted the chat where I made a Claude artifact. That unshares it, doesn't it?**

Not reliably. Deleting the chat may not stop sharing, so delete the artifact itself if you want to be sure. To keep the artifact and stop sharing it, use Claude on the web or Claude Desktop:

1. Open the artifact and click "Shared," which is how the "Share" button reads once it's shared.
2. Next to "Copy link," open the menu that shows who can open it.
3. Choose "Only people invited." It then reads "Only you" if you haven't invited anyone.

People you added or invited keep access until you open their access level and select "Remove." With a keyboard, press Tab to reach "Remove."